To retire a workload identity federation rule so that external OIDC identities can no longer exchange tokens through it, an organization admin needs the rule's ID. That string fills the `federation_rule_id` path parameter of a POST request that ends in `/archive`:

```
POST /v1/organizations/federation_rules/{federation_rule_id}/archive
```

This is the Claude API's beta Archive Federation Rule endpoint. Authentication is by an `org:admin` OAuth access token; an Admin API key is refused.